An order of 700 units for SKU-0057 shows how quantities are sized in Anthropic's StockPilot inventory workshop. With `avg_daily_sales = 18.2`, `lead_time_days = 7` and `on_hand = 38`, safety stock is 191.1 and the raw quantity is 546 + 191.1 − 38 = 699.1. Rounding up to a multiple of the supplier's `min_order_qty` of 50 gives 700. The formulas, which combine 30 days of cover with safety stock and subtract current stock, are:

```
safety_stock = 1.5 × avg_daily_sales × lead_time_days
order_qty    = (avg_daily_sales × 30) + safety_stock − on_hand
```

Both come from the reorder-policy skill.